An internal tools engineer is adding a dropdown to an admin panel so that colleagues can choose how many tokens Claude puts into summarizing warehouse reports. He needs the exact values and the order to display them in.

The setting is called effort on the Claude API, and it has five levels. From lowest to highest, they are `low`, `medium`, `high`, `xhigh` and `max`. The `xhigh` level falls between `high` and `max`. In Python, he can keep them as an ordered tuple:

```python
levels = ("low", "medium", "high", "xhigh", "max")
```

The selected string goes into the Messages API request as `output_config={"effort": effort}`. Available levels differ by Claude model, so the dropdown should leave out any level that the configured model lacks.